**Fetching MCP tool definitions without showing them all to the model**

A Model Context Protocol (MCP) host can know about all of a server's tools while the model sees only the ones that a task calls for. The host still sends `tools/list` to retrieve the definitions in the usual way, then holds them back from the model's context. In their place the model receives a small `search_tools` meta-tool for looking up capabilities, and a full definition enters context only when it is required. This arrangement is called progressive tool discovery.